**The `DirectoryAdded` hook**

`DirectoryAdded` is a Claude Code hook, an event that fires at a defined point in a session, and it was added in version 2.1.219. It fires after a new working directory has been registered mid-session. Two actions trigger it: the `/add-dir` command, and the SDK's `register_repo_root` control request.